Mei builds a tool that surveys the layout of university department sites. She only wants the top few levels of each page's structure, not every nested link, and asks how to control how far down a read goes.

The answer is the `depth` input of `read_page`, the tool in the Claude Messages API's browser toolset that returns a page's accessibility tree. `depth` is a number that sets the maximum tree depth. It is optional and may be null. Its default is 15, and the smallest allowed value is 1, so 0 is below the minimum.

An input for a shallow read of three levels looks like this:

```json
{"depth": 3}
```

A smaller `depth` is also one of the two ways, alongside `ref`, to narrow a read whose output exceeds the 50,000-character cap.